**One customer misconfigures their own key. Do my other customers go down with them?**

Some of our customers use our Enterprise Frontier Safeguards bucket and key, and one holds their own.

Usually not. Under Enterprise Frontier Safeguards (EFS), a failure of a customer's own key or bucket usually affects only that customer. Keep the word "usually" when you explain this, since it isn't an absolute guarantee.

The reach is wider when the failure is on your side. If your platform's key or bucket fails, every customer whose traffic uses it is affected. In your setup, a problem with your bucket or key reaches all the customers relying on it, while a problem with the one customer's bucket or key is typically limited to them.